A developer maintains an internal help-desk assistant that reaches Claude through Amazon Bedrock. While drafting a checklist of which workloads may run under Anthropic's enterprise safeguards, she adds a shortcut: any traffic is fine as long as the cloud provider has signed the relevant agreement.

That shortcut is wrong for one kind of data. Enterprise Frontier Safeguards (EFS) on Amazon Bedrock, currently in beta, must not be used for traffic that includes protected health information (PHI). A Business Associate Agreement (BAA) with the cloud provider does not lift this restriction. With or without such a BAA, PHI traffic stays out of EFS.

She replaces the shortcut with a test based on content: if a workload's traffic includes PHI, it does not go through EFS on Bedrock. The presence of a cloud-provider BAA is removed from the checklist as a reason to approve a workload.